**Q: Before I open it, what code does the Cookbook's synthetic test data notebook actually contain?**

"Generate synthetic test data for your prompt template," published in the Claude Cookbook on August 16, 2024, is a Python notebook with functions for four jobs:

- Extracting variables, the `{{double-brace}}` placeholders, from a prompt template.
- Constructing example blocks, which are XML-formatted sets of variable values.
- Generating test cases with Claude through the Claude API.
- Iteratively refining the results.

Among its helpers, `extract_variables` handles the first job and `construct_example_block` handles the second. Together the functions take you from a template with empty placeholders to synthetic test cases that you can use to evaluate or improve the prompt.